Each visitor to an escape-room venue's hint chat has a separate thread, while the C# server shares one Claude client among them all. The developer has configured that client to switch models after a declined request and now needs each thread's switching state kept apart from the others.

The client uses `BetaRefusalFallbackHandler` (namespace `Anthropic.Helpers`), the Anthropic C# SDK's refusal fallback for platforms other than the Claude API and Claude Models on Google Cloud (Anthropic managed). Its per-conversation state comes from `BetaFallbackState.Create()`, and a `using` block around `Use()` puts that state in scope:

```csharp
var fallbackState = BetaFallbackState.Create();

using (fallbackState.Use())
{
    // Claude calls for this visitor's conversation
}
```

The hint chat creates one state object per conversation and wraps that conversation's calls in its block. The handler isn't usable for `claude-sonnet-5-5` requests that send `between_tools`.